**Claude Tag: "Claude is over capacity right now" and "I hit API rate limits"**

Messages from Claude Tag that start "Claude is over capacity right now" or "I hit API rate limits" behave the same way as the message "I hit repeated API server errors". When such a message in a Slack thread says Claude will retry automatically, the user can wait for it. Mentioning `@Claude` in the same thread makes Claude retry sooner than the wait it named.